Empty placeholders are not supposed to appear in brand guidelines generated by Tribe AI's Brand Voice plugin for Claude Cowork. If the analyzed material supplies no data for one of the outline's sections, that section is left out altogether instead of being kept as an unfilled shell. The instruction appears in the introduction of the plugin's guideline template and again as the first item of its "Template Usage Notes".